# Lab exercise: editing a Claude Code mod while it runs

This exercise practices the edit-and-reload loop for mods in Claude Code v2.1.287 or later. A mod is a plugin whose hooks module, a JavaScript file here, registers event handlers called hooks. The mod is `first-mod`, which keeps a tool-call count in `calls`.

**Step 1: load it.** Start an interactive session with the directory attached. The flag applies to this one session and installs nothing.

```bash
claude --plugin-dir ./first-mod
```

**Step 2: confirm it loaded.** The mod adds `/tally` from its `session.start` hook:

```javascript
on('session.start', async ($, e, next) => {
  await $.command.register({
    name: 'tally',
    description: 'Show how many tool calls Claude has made',
  })
  return next(e)
})
```

Look for `/tally` in the command list. Its absence tells you the module didn't load, so resolve that before continuing.

**Step 3: watch the spinner.** Send `list the files here and read the README`. The following hook keeps Claude Code's usual spinner and sets its `suffix` prop, producing text such as `Thinking · tool calls: 2…`:

```javascript
on('ui.render', { component: 'Spinner' }, async ($, e, next) => {
  return next({ ...e, props: { ...e.props, suffix: ' · tool calls: ' + calls + '…' } })
})
```

**Step 4: edit and save.** With the session still open, change `' · tool calls: '` to `' · tools used: '` in `register.js`. Claude Code hot-reloads the module, and the transcript gains a line saying `first-mod` reloaded, along with a list of its hooks.

**Step 5: observe the result.** The next spinner carries the new wording, as in `Thinking · tools used: 1…`. The number has restarted because a reload runs `register` once more, which puts `calls` back at `0`.